Lining up the same security control across several organizations needs a key that does not change from one to the next. Claude.ai Security posture provides it. Every control, which is a setting or practice that Anthropic recommends, comes with two labels. One is the display name. The other is a string such as `sso_enabled` for single sign-on, identical in all organizations, and that string is the control's identifier.